An engineer at an advisory firm is reading through a plugin before his colleagues start using it. He wants to know what information each helper agent is handed when a potential client's documents are processed, and what it is expected to send back.

In the prospect-intake skill of Anthropic's Claude for Financial Advisors plugin, those helpers are `statement-extract` subagents, and their inputs are deliberately narrow. Each one receives two things: a single file path and the prospect's name. From that file it returns the accounts it found as a normalized record, meaning the data is put into a common shape. The record arrives with data-quality flags already attached and with its inferred-vs-read marking already done, the marking that separates figures worked out or assumed from figures read directly off the page. The engineer can therefore expect the main Claude session to receive one finished record per file.